**Registered redirect URIs and exact matching**

Registration comes first: a Model Context Protocol (MCP) client's redirect URIs have to be on file with the authorization server. The server then has to compare the redirect URI it receives with those pre-registered values, and the comparison is exact. Both steps are MUST-level rules in version 2026-07-28 of the MCP specification. Their purpose is to stop an attacker's crafted redirect URI from leading users to a phishing site, the threat known as open redirection.